**Bare repository folders and `allowed-tools` in Claude Code**

A folder looks like a bare repository to Claude Code when it holds a `HEAD` file directly beside `refs` or `commondir`. This affects `allowed-tools`, the skill frontmatter field that pre-approves commands such as those injected with `` !`<command>` ``. When the closest repository at or above the working directory looks bare, Claude Code ignores `allowed-tools` for a Bash command that contains `git` or that it can't parse. If you trust the folder, allow the command with `/permissions` in the session.